`AWS_REGION` and `ANTHROPIC_AWS_WORKSPACE_ID` are the environment variables that hold the two required settings of a Claude Platform on AWS client: the AWS region and the workspace ID. Claude Platform on AWS is Anthropic-operated access to the Claude Developer Platform through AWS infrastructure. Each value can be passed as a constructor argument instead, but neither has a default fallback. In Python, with both variables set, the client takes no arguments:

```python
from anthropic import AnthropicAWS

client = AnthropicAWS()
```